**What happens, step by step, when Claude refuses halfway through a streamed reply?**

*I'm writing a chat UI with server-side fallback turned on, and I'd guessed the backup model starts over from scratch.*

On a stream it continues instead. Under the Claude API's server-side fallback beta (header `server-side-fallback-2026-07-01`), the order is:

1. `message_start` names the requested model.
2. At the refusal, the open block closes.
3. A `fallback` block marks the handover.
4. The fallback model carries on.

It picks up from the first model's `text` blocks alone. Blocks of other types remain in `content`, but the fallback model doesn't read them.

Two caveats apply. Requests that enable Resumable Messages follow different rules about which blocks stay. A request with a schema (structured outputs or strict tool use) might get no fallback at this point.